"Too busy" is the label that a restaurant menu translator's admin panel puts on both 429 and 529 responses from the Claude API. The owner keeps asking whether the company is overusing the service, and the label cannot answer that.

The two statuses have different causes. A 429 `rate_limit_error` is about your own organization's usage: it hit a rate limit, reached its usage tier's monthly spend cap, reached a spend limit on the Claude Code workspace, or increased usage sharply. A 529 `overloaded_error` says that the API is temporarily overloaded, which can happen when traffic is high across all users.

Separate labels fix the panel. A 429 should prompt a look at the organization's usage and limits; the tier spend-cap variety keeps failing until access resumes. The Claude SDK retries both statuses by default unless an `x-should-retry` header says otherwise.